**Q: My scheduling assistant should only offer a "find free slots" tool while the user's calendar is connected. What does that look like in code?**

Create the Anthropic Python SDK tool runner with the `inline-tools-2026-09-15` beta, then add or remove the tool from inside the loop as the connection changes:

```py
runner = client.beta.messages.tool_runner(
    max_tokens=1024,
    model="claude-sonnet-5-6",
    betas=["inline-tools-2026-09-15"],
    tools=[get_time],
    messages=[{"role": "user", "content": "Find a slot for a 30 minute call with Sam next week."}],
)
for message in runner:
    if calendar.just_connected():
        runner.add_tools(find_free_slots)
    if calendar.just_disconnected():
        runner.remove_tools(find_free_slots)  # or by name: "find_free_slots"
```

Here `get_time` and `find_free_slots` are your `@beta_tool` functions and `calendar` is your own object. `remove_tools()` accepts either the tool or its name as a string. The `betas` argument is required because the runner doesn't add it.